**Three things to write down for a subagent**

Creating a subagent in code with the Claude Agent SDK (Python) means supplying a summary of its job and the situations that call for it, the instructions it follows, and the tools it works with. For an expense approver, the summary says it handles submissions at or under the policy limit, the instructions say to confirm amount and category, and the tool list holds the policy lookup. These go into the `description`, `prompt` and `tools` arguments of `AgentDefinition`.

```python
approver = AgentDefinition(
    description="Approves expenses under policy limits. Use for any submission where the amount is at or under the limit returned by check_policy.",
    prompt="You approve expense submissions that are within policy. Confirm the amount and category, and remind the submitter if a receipt is required.",
    tools=["mcp__expense__check_policy"],
)
```